**Stopping a Claude-made widget from using a service**

The way to withdraw access from a home screen widget depends on the service. For a website, the user deletes the widget. For Claude or a connected app, there is a switch to turn off, which leaves the widget paused until the user taps "Allow" once more. A confirmation comes first when a connected app or a scheduled task's data is involved, since saved data will be erased. In Claude for Android (custom widgets, beta on Pro, Max, and Ultra), that switch is under "Permissions" in the menu at the top of the widget's page.